Day one instead of week three is how Anthropic describes the time it takes a new advisor to become productive with help from one of its advisor skills. The skill gets there by connecting the firm's tools and automatically running the first meeting prep. It is called Advisor onboarding, and it ships in the Claude for Financial Advisors plugin.